**Retiring an environment with AWS credentials**

Grace is a cloud engineer whose team uses Claude Platform on AWS. A colleague handed her a command for retiring an environment, but it points at api.anthropic.com and expects an Anthropic API key, while she works with AWS credentials.

The beta Archive Environment endpoint has its own form on Claude Platform on AWS: a regional host and a request signed with AWS SigV4, which curl performs through `--aws-sigv4`.

```bash
curl https://aws-external-anthropic.$AWS_REGION.api.aws/v1/environments/$ENVIRONMENT_ID/archive \
    -X POST \
    -H 'anthropic-version: 2026-10-21' \
    -H 'anthropic-beta: managed-agents-2026-04-01' \
    --aws-sigv4 "aws:amz:$AWS_REGION:aws-external-anthropic" \
    --user "$AWS_ACCESS_KEY_ID:$AWS_SECRET_ACCESS_KEY" \
    -H "x-amz-security-token: $AWS_SESSION_TOKEN" \
    -H "anthropic-workspace-id: $ANTHROPIC_AWS_WORKSPACE_ID"
```

The region appears both in the host and in the signing string. Her access key ID and secret go in `--user`, the session token goes in `x-amz-security-token`, and the workspace ID goes in `anthropic-workspace-id`. The archived environment cannot be used to create new sessions.